When an MCP tool ought to refuse arguments it does not recognize, its input schema should be built with `z.strictObject`. More generally, a tool's inputs should be declared as an object schema from the Zod library, carrying constraints and explanatory `.describe()` text, rather than the v1-style raw shape:

```typescript
inputSchema: z.object({ q: z.string() })   // v2 object schema, not { q: z.string() }
```

This input guidance is one of the tool-design items in the quality checklist of the Node/TypeScript MCP Server Implementation Guide (SDK v2), in the anthropics/skills mcp-builder skill.